**Q: Is there a GET-only or read-only mode for a host in a Managed Agents environment?**

A Claude Managed Agents (beta) cloud environment doesn't work at that level. It grants network access by host, not by operation, so a host in `allowed_hosts` (the environment's host allowlist) can receive uploads from the sandbox as well as serve downloads. `git push` and package publishing are both examples of uploads that can go to an allowed host.

Don't assume that an upload will fail for lack of a login, either. The sandbox can use any credential that a command supplies, including one that someone hid in text the agent reads. Treat each allowed host as a place the sandbox can write to, and list only hosts you operate or trust.